**Edge case for the commerce-agents `planning-goals` skill: the only match for a step costs more than that step's budget share. Drop it and call it a gap?**

Keep it. The skill, from the shopping agent in anthropics/commerce-agents, says a sole match over the step's share stays on the step, marked over budget. This follows from applying the empty-result and stated-constraint rules per step. Two related conditions govern a step's status. Claude is to count a step as covered only once a search in the current conversation has returned its item. It may call a step a gap only after running a search broad enough to have found that item, so a narrow search that comes back empty is insufficient.